Reviewing a trend-report job for a fashion retailer, a developer finds helper agents with names nobody on the team chose. She wonders what instructions they follow and which model they run on.

They are inline agents: in Claude Managed Agents (beta), agents defined by the workflow itself, the program that an agent writes to run many agents. An inline agent has the system prompt the workflow wrote, not the system prompt of the session agent (the agent the session runs). Its name and description are the ones the workflow gave it, and the server assigns a name if the workflow gave none. That accounts for the unfamiliar labels.

The model is inherited: an inline agent uses the session agent's model. She can spot these helpers by reading each thread's `agent` field, which has `type` `inline` and no `id` or `version`.